**Q: Our plugin already supports auto-connect. Does Sign in with Claude replace it?**

It doesn't replace it; the two work alongside each other. Auto-connect lets Team and Enterprise admins connect plugins for everyone in their organization. Sign in with Claude, released in beta on December 16, 2026, lets users sign up for or sign in to a supported plugin with their Claude account. Anthropic says that supporting both gives a plugin more reach, because it becomes easier for individuals and for organizations to connect. A developer who has auto-connect in place can therefore add Claude as a sign-in option and keep both.